**Q: New to the TypeScript Agent SDK. What do I get back from `readFile()`, and how would I notice if I only got part of the file?**

A successful `readFile()` call returns an `SDKControlReadFileResponse`:

```typescript
type SDKControlReadFileResponse = {
  contents: string;
  absPath: string;
  truncated?: boolean;
  encoding?: 'base64';
  lossy?: boolean;
};
```

`contents` is the file's text. If you requested `encoding: 'base64'`, it holds base64 data instead, and the response's own `encoding` field is set to `'base64'`. `absPath` gives the resolved absolute path. For partial reads, check `truncated`: it is set when the file was longer than the `maxBytes` cap and the contents were cut at that limit.